Two pull requests for a crossword-hint generator each add Claude through the team's Google Cloud project. One imports `AnthropicVertex`, the other `AnthropicGoogleCloud`, and the reviewer assumes these are old and new names for one class.

They are separate clients for separate offerings. The Anthropic SDK for your language serves both ways of running Claude through Google Cloud, and the client you pick decides which one you reach:

- A name containing `GoogleCloud`, such as `AnthropicGoogleCloud`, goes to Claude Models on Google Cloud (Anthropic managed), where Anthropic operates the Claude API.
- A name containing `Vertex`, such as `AnthropicVertex`, goes to Claude Models on Google Cloud (Google managed), part of Google Cloud's Agent Platform.

The rule holds in every SDK. Go writes the words in all lowercase, as `googlecloud` and `vertex`, so a case-sensitive search misses them. The reviewer should ask which offering the project uses and keep the matching client.